If a turn ends and its scripts end with it, with each open call receiving a result marked `is_error` (`isError` in Java and PHP, `IsError` in C# and Go), the cause may be an error that Claude Managed Agents (beta) with async tools doesn't treat as a stop. An answer sent for one of those closed calls has no effect on the call. One error that behaves this way is the `session.error` event that ends the turn because of a safety check by Anthropic.